An intern has a fresh machine and an afternoon to get her team's database agent running. What must she install first?

The self-hosted sandbox of the MongoDB Atlas cookbook for Claude Managed Agents (anthropics/claude-cookbooks) requires Docker and the `ant` CLI on the host's PATH. The CLI must be the same build pinned in the `Dockerfile` by `ARG ANT_VERSION`, which its README gives as 1.10.0, downloaded from the anthropics/anthropic-cli GitHub releases:

```sh
VERSION=1.10.0   # must match ANT_VERSION in Dockerfile
OS=$(uname -s | tr '[:upper:]' '[:lower:]')
ARCH=$(uname -m | sed -e 's/x86_64/amd64/' -e 's/aarch64/arm64/')
curl -fsSL "https://github.com/anthropics/anthropic-cli/releases/download/v${VERSION}/ant_${VERSION}_${OS}_${ARCH}.tar.gz" \
 | sudo tar -xz -C /usr/local/bin ant
ant --version
```

Next she exports the environment ID and environment key and starts the poller:

```sh
export ANTHROPIC_ENVIRONMENT_ID=env_...
export ANTHROPIC_ENVIRONMENT_KEY=sk-ant-oat...
./start.sh
```

Finally she creates a session pointing at that environment ID and sends it a message.